The first version of a geology lab's core-sample analysis agent used a home-made loop: a script checked a queue, started a container for each job, and ran commands inside it. The lab's developer wants to stop maintaining that script.

Self-hosted Claude Managed Agents on Kubernetes has this machinery in its `cma-sandboxes` Helm chart. The chart runs a dispatcher, a component that polls the server for work. The dispatcher gives every session a sandbox pod of its own, and inside that pod a worker runs the agent's shell and file tools.

The server that the dispatcher polls comes from the second chart, `cma-server`. That chart applies the database schema and runs two servers behind a Kubernetes Service. The servers live in the namespace `cma-server`, while the dispatcher and sandbox pods live in `cma`. The PostgreSQL database is supplied separately from both charts.